**Cloud sessions** is the first toggle an Owner turns on at **Organization settings > Claude Code** under the unified HIPAA configuration, the Claude Enterprise setting for organizations with a Business Associate Agreement. The step comes after the waiting period of at least 1 hour from applying the configuration, and after any **Cloud features aren't available yet** message is gone. **Remote Control** is optional and comes second, because it needs cloud sessions to be on. Turn on only what the organization's policies allow.